**How a 23:59:59 timestamp is read**

A timestamp like 23:59:59 is not taken literally when querying token usage through the Claude API. Because it sits in a minute's final second, it is treated as the beginning of the minute that follows, so `2026-03-01T09:14:59Z` is read as 09:15:00. The rule covers both range boundaries, `starting_at` and `ending_at`, of the beta endpoint `GET /v1/organizations/analytics/usage` (Get Token Usage By Dimension).

```
starting_at=2026-03-01T09:14:59Z
```